A training coordinator at a law firm ran workshops on Cowork last month. She would like to know whether colleagues kept using it afterwards, and a hallway poll has told her little.

The Claude API's Get Activity Summaries endpoint includes three Cowork counts in every daily entry:

- `cowork_daily_active_user_count`: users with Cowork activity on the requested day
- `cowork_weekly_active_user_count`: users with Cowork activity in the 7-day rolling window
- `cowork_monthly_active_user_count`: users with Cowork activity in the 30-day rolling window

A range that starts before the workshops lets her compare the periods:

```
GET /v1/organizations/analytics/summaries?starting_date=2026-02-01
```

The most recent days may be revised by a few percent. The endpoint is available to organizations on a Claude Enterprise plan and requires an API key with the `read:analytics` scope.